**How does Airtree use Claude Cowork for performance self-reviews?**

According to Jackie Vullinghs, a Partner at the venture capital firm Airtree, the firm's Head of People wrote a detailed prompt that helps staff draft their self-reviews in Claude Cowork, Anthropic's agentic tool for non-technical knowledge work. Airtree keeps goals, metrics and one-on-ones in Notion, next to its performance framework. Cowork triangulates that context and forms a view of a person's performance, their wins and their areas for improvement, calibrated to Airtree's own frameworks and goals. Vullinghs offered this as one example of the team building its own workflows rather than waiting to be shown what was possible.